**Session idle timeout and Maximum session length for Claude Code**

Session idle timeout and Maximum session length are organization settings in Claude for Government that bound how long a Claude Code sign-in lasts. The sign-in holds until either is reached, and at most 30 days. It also ends when the user's account is deactivated or an administrator signs the user out. Claude Code, which is in early access in Claude for Government, then asks the user to sign in again, done with `/login` at the Claude Code prompt.